Last week an administrator removed a model from the gateway's list, but Luis, a mobile developer on Windows, still sees it in Claude Code's `/model` picker. The gateway's `/v1/models` endpoint has been failing since the same change.

He is looking at a saved copy. Gateway model discovery, the opt-in model lookup for Anthropic Messages gateways, caches its results and refreshes them at every startup. The file is `~/.claude/cache/gateway-models.json`, or `%USERPROFILE%\.claude\cache\gateway-models.json` on Windows. When `CLAUDE_CONFIG_DIR` is set, the cache sits under that directory instead.

If the request fails, or the gateway has no `/v1/models` implementation, the picker falls back to the list cached at the previous startup or to the built-in model list. Once the endpoint answers again, Luis restarts Claude Code and the refreshed list is cached.